**Q: I mostly write TypeScript, and I heard Anthropic's SDK support for browser use and computer use is a Python-only thing. Am I out of luck?**

No, TypeScript is covered. According to Anthropic's Claude changelog entry of October 7, 2026, both the Python SDK and the TypeScript SDK have these classes. Each SDK includes two of them: one class for the browser use tool and another for the computer use tool. They are meant for developers who build on either of those tools. Keep in mind that the classes were announced as beta, and that status applies in TypeScript and in Python alike.